**`structured_output` and schemas that no output can satisfy**

`structured_output` can come back as `None` (Python) or `undefined` (TypeScript) on a Claude Agent SDK result with `subtype: "success"` when the schema is impossible to satisfy. A string whose `minLength` is greater than its `maxLength` is one example. If the value is missing repeatedly with a schema you believe is correct, look for constraints that contradict each other. When none turn up, simplify the schema until outputs validate, then reintroduce the constraints one at a time.